# The two-CA limit in multi-install MCP tunnels

A Claude Enterprise MCP tunnel is limited to two certificate authorities (CAs), and a replacement needs room for one more. The tunnel stack never renews a CA, and requests fail after it expires, so making room has to fit inside the deadline: the expiry date, or more than 90 days earlier for a supplied CA and key.

The count covers every entry under **Certificates** that isn't revoked, expired ones included. With two listed, there are three cases, checked in order. A half-finished replacement in which setup did not stop at the limit needs no room and continues with the recorded old fingerprint. Next, if two clusters or two Docker Compose first hosts each use one CA, an install has to be removed. In every remaining case, revoking an unused certificate is the remedy.

Consider clusters A and B, each using one of the two CAs, where A's expires sooner. Cluster A is the one to remove. For a Docker Compose install, hosts added to it are removed beforehand. What follows depends on B's CA:

- **It needs no replacement.** Add A again, and the work ends there.
- **It needs replacement.** A stays out until the last step of B's procedure is complete. Adding A earlier would bring a new CA that takes the freed room.

In both cases, A must not come back with a revoked CA.

A team that skipped this check may see setup stop at the limit in the middle of a replacement. Restarting the procedure is then the wrong response. The team makes room and resumes at **Run setup** with the old fingerprint from its records.